`/claude-api api-version` is the command that Anthropic presents as the easiest way to upgrade code from Claude API version `2023-06-01` to version `2026-10-21`.

```text
/claude-api api-version
```

The upgrade itself consists of switching requests to the new version, updating code for the breaking changes and for the new SDK or CLI version, and testing before release. Calls to Claude models numbered 4.6 or lower on Amazon Bedrock are an exception and remain on the API version they already use.